**Q: How do I look up a single domain rule on a Claude Tag Bundle, and what happens to traffic if I delete it?**

In Anthropic's beta Claude Tag API, a Bundle Domain is an entry that allows or blocks requests in the sessions that can use a Bundle. Get Bundle Domain returns one of them, and Delete Bundle Domain removes one. Both use the same path:

```
GET    /v1/organizations/claude_tag/bundles/{bundle_id}/domains/{domain_id}
DELETE /v1/organizations/claude_tag/bundles/{bundle_id}/domains/{domain_id}
```

After a deletion, the requests that the Bundle Domain allowed or blocked are decided by whatever else covers them. Deleting an allow entry or a block entry therefore has no fixed outcome of its own. Whether those requests go through afterward depends on what else applies to them.